A graduate student who uses Claude Code for analysis scripts is looking at an HTML breakdown of his usage. Before trusting the numbers, he wants to know what produced them.

In the session-report skill, from Anthropic's anthropics/claude-plugins-official repository, the data comes from an analyzer script bundled with the skill, `analyze-sessions.mjs`. The script sits in the same directory as the skill's SKILL.md file, and the skill tells Claude to run it by its absolute path:

```sh
node <skill-dir>/analyze-sessions.mjs --json --since 7d > /tmp/session-report.json
```

Here `<skill-dir>` stands for the directory that holds SKILL.md. The command runs the analyzer with `node` over the default window of the last 7 days and writes its JSON output to `/tmp/session-report.json`. Running this command is the first step of the skill, and the later steps read that file and build the page from it.